**Restricting who can trigger a Claude Code skill**

A skill such as `/deploy` may be one that Claude shouldn't start by itself, while another skill may be meant for Claude alone. Claude Code lets both the user and Claude invoke skills unless the skill's frontmatter says otherwise. To leave a skill to Claude only, set `user-invocable: false`. To stop Claude from launching it independently, set `disable-model-invocation: true`.